**I'm worried that exporting to FHIR from clinical-note-extract throws away the link back to the original note. Does it?**

No, the mapping has a place for it. The clinical-note-extract skill (Anthropic's anthropics/healthcare repository) records provenance for each extracted field through `span`, the verbatim text from the clinical note, and `location`. In the optional FHIR export, `span` and `location` go into `Condition.note` or into a provenance extension. The export works on records that have already been validated, and validation includes confirming that each non-null field's `span` appears verbatim in its note.